**Q: Say someone had access through the old parent folder and also has it through the new one, but at a different level. Does the Compliance API capture that when an artifact folder moves?**

Yes, through two counts on the `claude_artifact_folder_moved` activity from `GET /v1/compliance/activities`. Both cover people with whom a containing folder (one holding the moved folder directly or through other folders) was individually shared both before and after the move. `member_raised_count` counts those whose access level was higher afterward, and `member_lowered_count` counts those whose level was lower.

When several containing folders were shared with the same person, that person's level is the highest any of them gave. The moved folder's own sharing is not part of the comparison. Either field is absent when it could not be determined, so don't read a missing count as zero.